Consider a company with two Anthropic organizations: one is applying for a program, and the other creates user profiles. If it links a cloud account in the Verification Portal only for the program, it links from the applying organization, or from the one that already has the program. If it links only to send user profile IDs, it links from the profile-creating organization. When it wants both purposes across those two organizations, the question of which to use goes to its Anthropic account team.